# Worked Example: A Tutoring App With a Whiteboard

Suppose a small team ships a desktop tutoring app built with Electron and wants Zoom lessons to run inside it. The team turns to the Zoom plugin, a partner-built Claude plugin in the `anthropics/knowledge-work-plugins` GitHub repository, and compares the project with the plugin's Electron Meeting Embed use case.

**Checking the fit.** Electron Meeting Embed applies when a developer ships an Electron desktop app, needs native-like meeting controls in the app's workflows, and needs meeting modules that go past basic join/leave, such as recording, participants, share and raw data. The tutoring app is an Electron product, tutors should control lessons from within its own workflow, and the team wants the participants and share modules. All three conditions hold.

**Getting into a lesson.** Following the typical flow, the team has its backend sign a short-lived Meeting SDK JWT, which is a JSON Web Token for Zoom's Meeting SDK. Next, the Electron app initializes the SDK and authenticates. The app then starts the meeting for a tutor, or joins it for a student, and binds controllers.

**Choosing advanced modules.** With the meeting entered and controllers bound, the flow reaches its optional stage, where raw data, webinar and whiteboard are enabled as needed. Tutors want to sketch during lessons, so the team enables whiteboard. It has no use for webinar or raw data and leaves both off, which the flow permits because these advanced modules are optional.